Starting a new integration that reads Claude's replies as JSON means picking an SDK call. If you want each response validated against your schema without writing that step yourself, take the recommended route, `client.messages.parse()`. The alternative is the direct route: call `messages.create()` and include `output_config: {format: {...}}` in the request. Either way you are using JSON outputs, the part of Claude API structured outputs that controls the response format.